The Claude Code extension for VS Code gained two features in version 2.1.323. One is a Claude Code trust prompt, shown before the first session in a folder that the user hasn't trusted; if the user declines, the folder's settings and MCP servers are left unused. The other is live output in the chat: while a Bash or PowerShell command is running, its output appears under the command's card.